# Design note: showing hook-rejected messages in a chat client

**Context.** Our client uses the TypeScript Agent SDK and has a `UserPromptSubmit` hook that can reject messages. Each `SDKUserMessage` gets a `uuid`, because Claude Code echoes one in `user_message_uuid` only when the message has it. The client uses that echo to update each message's status.

**Decision 1: success doesn't mean answered.** When the hook blocks a message that starts its own turn, or stops it with `continue: false`, the result is a success with `is_error: false` and `num_turns: 0`. It echoes the `uuid`, so matching works as usual. It has no `terminal_reason`, so we display the `result` field, which holds the block message or stop message.

**Decision 2: never describe a stopped message as withheld from Claude.** For a message picked up while another turn is running, two hook outputs make Claude Code stop it:

- Output that sets `continue: false`, including when `decision: "block"` is set beside it.
- A prompt hook's `ok: false` answer without `continueOnBlock: true`.

The message then waits for a turn of its own, and we receive a result for it. Its text stays in the conversation and Claude sees it on the next turn, so the client leaves it visible in the transcript.

**Decision 3: time out the case with no result.** If the hook's output at mid-turn pickup is only a block, Claude Code drops the message instead. It never gets to Claude or to a later turn, it produces no result, and no result's `user_message_uuids` list (v0.3.259 or later) contains it. Messages sent during a running turn therefore get a timer, and the client stops waiting when it expires.